`claude_user_role_updated` is an activity type in Anthropic's Compliance API feed, listed with `GET /v1/compliance/activities`. Despite its name, it covers more than role edits. It is recorded in three cases: a user's role within the organization was changed, the user was added to the organization, or the user was removed from the organization. The affected person is identified by two required strings, `user_email` and `user_id`, which give the email and ID of the user whose role was changed.